**Worked Example: Matching a Task List to DataCamp Plugin Tool Names**

The DataCamp plugin for Claude lists its tools by name in the Claude marketplace, and each name joins a verb to an object. Suppose a training lead writes down the jobs involved in preparing a new team, then looks for the listed tool whose name fits each one.

**Reviewing material.** The lead wants to look at a course, an exercise, and a cheat sheet. The matching names are `get_course`, `get_exercise`, and `get_cheat_sheet`. Had the plan involved other formats, the plugin also lists `get_blog`, `get_certification`, `get_code_along`, and `get_competition`.

**Assembling a custom track.** Creating the track matches `create_custom_track`, and changing it matches `edit_custom_track`. An external resource matches `create_custom_track_external_resource`. Looking up the track matches `get_custom_track`, and looking up its enrollees matches `get_custom_track_enrollees`.

**Setting up people.** Managing groups and members belongs to team admin, which requires authentication, so the lead must be signed in for this job. A new team matches `create_team`, adding a person matches `add_team_member`, and an invite link matches `create_invite_link`. A waitlist entry has two possible matches, `approve_waitlist_entry` or `deny_waitlist_entry`. Looking up a group matches `get_group`.

**Winding down.** The verbs differ at this step. The listed name for the custom track is `archive_custom_track`, while the listed name for the team is `delete_team`.